**Persisting environment variables from a Claude Code hook**

A plugin that wants to record a value such as the project type as an environment variable does so by appending an `export` line to `$CLAUDE_ENV_FILE`, for example `echo "export PROJECT_TYPE=nodejs" >> "$CLAUDE_ENV_FILE"`. Only one Claude Code hook event can use that variable, according to Anthropic's hook-development skill: the one that fires as a session begins and serves to load context and set up the environment. Its name is SessionStart.

```json
{
  "SessionStart": [
    {
      "matcher": "*",
      "hooks": [
        {
          "type": "command",
          "command": "bash ${CLAUDE_PLUGIN_ROOT}/scripts/load-context.sh"
        }
      ]
    }
  ]
}
```